**Issuer, audience, JWKS URL: what should my Claude Desktop bootstrap server expect for Entra versus Okta?**

These are the values to validate when Claude Desktop presents an access token in PKCE mode to the bootstrap server, your endpoint for per-user configuration.

For Microsoft Entra ID with token version `2`, `iss` is `https://login.microsoftonline.com/TENANT/v2.0`, `aud` is your client ID, and the signing keys (JWKS) are at `https://login.microsoftonline.com/TENANT/discovery/v2.0/keys`. New Entra registrations emit v1 tokens by default, so those values match only once the accepted token version is `2`.

For an Okta custom authorization server, `iss` is `https://YOUR_DOMAIN.okta.com/oauth2/AUTH_SERVER_ID`, `aud` is the audience configured on that authorization server, and the keys are at `<issuer>/v1/keys`.